**Q: We archived a workspace last month, and now I want it on our telemetry destination's workspace list. I assumed any workspace ID would be accepted by the Claude API. Is that right?**

That assumption fails for archived workspaces. The beta Claude API endpoint Add a Telemetry Destination Workspace (`POST /v1/organizations/telemetry_destinations/{destination_id}/workspaces/{workspace_id}`) can't add a workspace that is archived and not yet on the destination's list. Both conditions are part of the rule: the workspace is archived, and it has no entry on that list. If your archived workspace was never added to this destination, the endpoint won't let you add it now. For a workspace that is already listed, a call to the endpoint changes nothing and returns the existing entry.